**If I self-host the sandbox for Claude Managed Agents, does the Claude model end up running on my hardware?**

It doesn't. With a self-hosted sandbox in Claude Managed Agents (beta), Claude keeps running on Anthropic's side, and that is where the next tool call is determined. What moves to your infrastructure is the execution of tools.

The piece you run is a program called a worker. When the agent makes a bash or file tool call, the worker performs it on your machines and returns the result. A worker is also able to serve custom tools. The loop is therefore split: Claude selects the tool remotely, your worker carries out the call locally, and the output travels back.